Omar handles finance and software purchasing for a twelve-person design studio on a Claude Team plan. The studio is about to bring Claude into its Slack channels, and Omar figures that the seats he already pays for will cover the work.

That assumption would stall the rollout. Claude Tag, the Team and Enterprise feature that has Claude working in Slack channels, pays for channel work out of the organization's usage balance. Individual seats don't fund it. On a Team plan, nothing runs until usage credits have been loaded into that balance.

Credits are bought at `claude.ai/admin-settings/usage`. The Claude Tag setup page can also offer a step for buying them, but only when the organization pays by card in US dollars and has no credits. If that step is skipped or never appears, the studio still needs credits loaded before designers start tagging Claude.